**Q: The TRES `paymentToInternalAccounts` query looked like the place to find a deposit account for matching a bill, but I suspect it's the wrong one. Am I right?**

You are right. The `tres-invoice-bill-matching` skill in the TRES Finance plugin for Claude Code warns about this. `paymentToInternalAccounts` maps wallet to asset on the TRES side and is useful for payout workflows, but it is not the source of `depositAccountId` for `matchApAr`, the mutation that links a ledger sub-transaction to an ERP invoice or bill. The skill tells Claude not to reach for it at that step. The `depositAccountId` is an ERP integration account, taken from the deposit account already set on the bill or invoice or, when none is set, chosen by the user from the results of the `integrationAccount` query.